Ninety percent of problems with Zoom Apps, the web apps that run inside the Zoom client, trace back to the domain allowlist, the global variable conflict, or missing capabilities. That figure is a claim made by the Zoom plugin's `zoom-apps-sdk` skill. For a developer debugging a broken app, it suggests three early checks: whether the domain was added in Marketplace, whether the code redeclares `zoomSdk`, and whether `config()` lists every capability in use.